**Q: Is Claude more limited in a DM than in a channel? I'm trying to understand what changes between the two in Claude Tag.**

Claude can do the basics in any Claude Tag space, whether that is a channel or a direct message (DM). Three things differ from place to place:

- **People:** who else is in the work.
- **Tools:** which tools Claude can use there.
- **Learning:** where Claude keeps what it learns.

For example, tools connected to a channel work for everyone in that channel. A correction that Claude saves in a public channel goes to the channel's notes, while one saved in a DM stays with you. To find out what applies in your current space, ask Claude: "what can you access from here?"